Management bios, a product catalog, an anonymized customer list and detailed financial statements sit at the back of a Confidential Information Memorandum, in the Appendix. The analysis of the numbers comes just before: working capital, capital expenditure history, cash flow, the balance sheet, an EBITDA bridge with margins, revenue split by segment, geography and customer type, 3-5 years of income statements, and management's forecast or budget if included. Anthropic's cim-builder skill, in its Investment Banking plugin, calls that analytical chapter the Financial Overview.